A code reviewer on a crossword-clue generator sees `Anthropic()` with nothing inside the parentheses and asks where the Python client finds its login. An earlier version of the file listed every ID by hand.

Both forms are valid under Workload Identity Federation, which authenticates workloads to the Claude API with short-lived tokens derived from an identity provider's JWT. You can pass explicit credentials to the constructor, or you can pass no arguments and let the SDK resolve credentials from environment variables or the active profile.

The SDK checks five sources in order, and the first one that yields a credential wins:

1. Constructor arguments
2. `ANTHROPIC_API_KEY` / `ANTHROPIC_AUTH_TOKEN`
3. An explicit `ANTHROPIC_PROFILE`
4. The federation environment variables
5. The implicit active profile

A stray `ANTHROPIC_API_KEY` therefore beats the federation variables without any notice. The CLI command `ant auth status` reports which source won.